**Getting a complete answer instead of its tail**

Receiving only the last part of a long answer was the earlier outcome in Claude Code when delegated work ran out of output tokens. The release dated November 13, 2026 (2.1.325) replaced that with a second request for the full answer in shorter form. This improvement covered subagents, the helper agents that Claude delegates to, when the output token limit had cut them off.